**Worked example: reading an old view event and a sharing change for one Claude Design project**

A design lead pulls two activities from the Compliance API feed (GET `/v1/compliance/activities`). Fields such as `actor` are trimmed here.

```json
[
  {"type": "design_project_viewed",
   "design_project_id": "design_proj_01HX...",
   "surface": "project_data",
   "access_via": "org_link"},
  {"type": "design_project_sharing_updated",
   "design_project_id": "design_proj_01HX...",
   "previous_scope": "org", "new_scope": "invited",
   "previous_link_permission": "edit", "new_link_permission": "view"}
]
```

The first event belongs to a retired type, so it dates from when content reads were still recorded. Its `access_via` value, "org_link", says the viewer came in through org-wide link sharing. That optional field could instead have held "owner", "member_grant" (an individually invited member), "trusted_service" (an authorized agent) or "design_system_reference" (a design system read indirectly through a project that uses it).

The `surface` value "project_data" means the project's full contents were read or made readable. It may have been a direct data read, which takes in conversations when the reader's access reaches them, or a render-token request, which exposes the files while the token lasts. The event does not say which. The remaining surfaces are "project" for an open, "file" for a single file, "version" for a saved version's files with their contents, and "export" for an authenticated export request. Version-history browsing that listed only names left no event.

In the second event, `previous_link_permission` shows that link visitors could edit before the change, and `previous_scope` shows the link was set to work for the organization. Both fields are optional. The scope is the project's stored setting, so organization-level settings may have admitted fewer people than "org" suggests. The legacy value "public" can also appear there.